**Connector verification labels and trust in an interactive app**

A connector's verification label in Claude, which is Verified, Community, or Custom, indicates how closely Anthropic has reviewed that connector. The label matters for interactive connectors, which display an app from a connected service inside a Claude conversation. That app is provided by the connector's developer, and the developer is responsible for the content it shows. Trust the app only as far as you trust that developer, and check the label to learn what level of review the connector has had.